Having a working HTTPS service that can approve or reject Claude prompts is only part of the setup. The feature that sends requests to that service, called the AI security server, must also be allowed for the organization. Both tasks, allowing the feature and setting up the server, fall to someone with the `organization:manage` permission, meaning an Owner or Primary owner. The feature is Inference hooks, and only Claude Enterprise organizations can use it.